Amazon Bedrock (bedrock-runtime) offers Claude's computer use tool, which operates a desktop through screenshots, clicks, and keystrokes, with the following Messages API statuses.

| Status | Claude models |
| --- | --- |
| Available | Fable 5.2, Mythos 5.2, Fable 5.1, Mythos 5.1, Fable 5, Opus 5.6, Opus 5.5, Opus 5, Opus 4.8, Sonnet 5.6, Sonnet 5.5, Sonnet 5, Haiku 5.5 |
| Beta | Opus 4.7, Opus 4.6, Opus 4.5, Sonnet 4.6, Haiku 4.5 |

Claude Mythos 5 appears in neither row for this platform.